Only the workspace you convert starts retaining data when a Claude Platform organization under legacy zero data retention (Legacy ZDR) brings its own key; the rest keep Legacy ZDR. The converted workspace moves to 30-day Standard data retention, and its retention cannot be disabled once the key is attached. Switching the workspace, attaching the key, and accepting the data retention terms all happen in the attach step of setup for customer-managed encryption keys (CMEK).